**Q: I'm new to prospecting. The lead-finder skill in Anthropic's Small Business plugin keeps talking about "signal." What is that, and which kinds score highest?**

Signal is evidence that something is happening at a company right now. It is worth 40% of the lead score, and the skill's scoring guide calls it the difference between a prospect list and a directory.

Two triggers sit at the top of the 0-to-10 scale. A new location, an expansion or a major permit filed scores 10, because the company is spending and its existing vendors may not scale. Hiring for a role related to what the owner sells scores 9, on the reasoning that the budget is already approved.